Claude Models on Google Cloud (Anthropic managed), where Anthropic operates the Claude API for a Google Cloud project, has `global` as its location. Claude Models on Google Cloud (Google managed), which Google runs within Agent Platform, has three kinds of endpoint: global, multi-region and regional. Location is one of the aspects in which these two Google Cloud offerings differ.